**An answer built from what survived**

When Claude Opus 5.6 reasons ahead of a reply, the answer rests on work that has already been examined. The model begins by putting the problem in its own terms. Next it tries out approaches and verifies what they yield, abandoning any path that fails to hold up. Only after that does it compose the response, using what remains. This preparatory process is the Claude Platform feature named thinking.